**Datadog SLO history, corrections and search endpoints**

`GET /api/v1/slo/{id}/history` reports the uptime of a Datadog SLO (service level objective) over a window. It takes `from_ts` and `to_ts` in Unix seconds, along with `target` and `apply_correction`. `GET /api/v1/slo/{id}/corrections` returns the SLO's status corrections. `GET /api/v1/slo/search` is a faceted search accepting `query`, `page[size]` and `page[number]`. All three appear in the endpoint reference of the datadog-api skill in Anthropic's claude-tag-plugins repository, which notes that bracketed params need `curl -g` or percent-encoding.